Obtaining a Zoom meeting's join token for live streaming is the one livestream endpoint without a `:master` scope in the granular OAuth scopes reference of the Zoom plugin for Claude. Its listed scopes are `meeting:read:live_streaming_token` and `meeting:read:live_streaming_token:admin`. The remaining livestream tasks each have unsuffixed, `:admin` and `:master` forms: reading livestream details uses `meeting:read:livestream`, updating the livestream uses `meeting:update:livestream`, and updating its status uses `meeting:update:livestream_status`.